`apiKey`, `awsAccessKey`, `awsSecretAccessKey` and `awsProfile` are the TypeScript and PHP options for an API key, access key, secret key and named AWS profile on the beta Claude Platform on AWS client. Other SDKs spell them differently:

- Go: `APIKey`, `AWSAccessKey`, `AWSSecretAccessKey`, `AWSProfile`
- Java: `.apiKey()`, `.awsAccessKey()`, `.awsSecretAccessKey()`, `.awsProfile()`
- C#: `AwsClientOptions.ApiKey`, `AwsClientOptions.AwsAccessKey`, `AwsClientOptions.AwsSecretAccessKey`, `AwsClientOptions.AwsProfile`
- Rust: `Auth::ApiKey`, `Auth::provider()` with `aws_credential_types::Credentials`, `Auth::Profile`

Ruby calls the secret key `aws_secret_access_key`, where Python has `aws_secret_key`.